**When does Claude Enterprise warn admins that the org is near its spend limit?**

Admins are notified twice, at 75% and at 90% of an org-level spend limit. Anthropic announced these spend-threshold alerts for Claude Enterprise on July 2, 2026. Their purpose is to give admins time to raise the cap before anyone gets blocked in the middle of a task. Anthropic's getting-started advice for admins includes configuring these alerts to stay ahead of overages. The admin thresholds shouldn't be confused with the in-app notifications that users receive, which come at 75% and 95%.